# Worked example: one user, two Slack DMs with Claude Tag

Priya has connected a Claude account and uses Claude Tag, Claude's presence in Slack. On one afternoon she messages `@Claude` in two places.

**First, a one-to-one DM.** She asks Claude to find something in her Drive. Because only she and Claude are in the conversation and her Claude account is connected, the session runs on her own claude.ai account. It reaches Drive through her personal connector with her credentials, and the usage bills to her seat.

**Then, a group DM.** Priya, Tomás and Claude are in a conversation about a bug, and she asks Claude to update a ticket in the team's issue tracker, which an admin has connected for the workspace. Here Claude Tag acts as neither Priya nor Tomás. It works under its own service accounts, the accounts provisioned for Claude in each connected tool, exactly as it would in a Slack channel. The tracker's audit log shows the change under Claude's service account, and the organization is billed.

The requester was the same in both cases. The type of conversation decided whose identity did the work and where the cost went.

**A later change.** Suppose Priya starts another group DM with a different set of people and Claude stays silent. She should not assume that it will behave as it did in the earlier group, because the people included in a group DM can affect whether Claude Tag answers. Admins also have settings that keep Claude from answering in group DMs, so an admin is the person to ask about both possibilities.